**Allowed workspace folders** is the Claude for Government setting that lists the folders members can pick as a project folder in Claude Desktop. Each listed folder brings its subfolders with it. The setting has a limit that administrators should know: it does not stop the shell commands Claude runs in a Code session (Claude Code inside Claude Desktop) from reading files elsewhere on the device. What confines those commands depends on the operating system.